**One prompt for sponsors and endpoints in Parkinson's disease?**

*Do I need two separate questions, one to list companies and another to compare their outcome measures? I'm mapping the Parkinson's landscape with Claude's ClinicalTrials.gov connector.*

No, a single request can cover both. For competitive intelligence and pipeline analysis, try:

```
What companies are developing drugs for Parkinson's disease? Analyze their trial endpoints
```

The first sentence asks Claude to find the sponsors, meaning the companies funding trials for the condition. The second asks it to examine the endpoints, the outcome measures those trials track. The connector has tools for this kind of work: `search_trials` finds studies by condition and sponsor, `search_by_sponsor` lists the trials a given company funds, and `analyze_endpoints` can compare outcome measures across many trials in a therapeutic area.